Checking credit usage, looking up authorized users, and seeing date ranges or accessible websites are account-level tasks that an AthenaHQ user can carry out from Claude. The AthenaHQ plugin in the Claude marketplace groups these four items under a capability named account context. AthenaHQ is a platform focused on how brands appear across AI answer engines.